Over-verification, meaning more checking than a task needs, has two causes on Claude Opus 5. One is explicit verification instructions in the prompt, for example "use a subagent to verify." The other is legacy harness scaffolding, the surrounding agent code that adds separate verification steps. Both are redundant because Claude Opus 5 verifies its own work without being told to. Removing the instructions and the scaffolding reduces wasted tokens, and quality does not drop as a result.